A ski resort's operations team has an assistant that compiles the daily lift and snow report. On the day of a children's race, they want one run written for parents. The developer's plan is to edit the assistant's instructions, launch the run, then quickly change them back.

Claude Managed Agents removes the need for that swap. When creating a session (a running instance of a stored agent), the `agent` field can use the type `agent_with_overrides`. It accepts replacements for `model`, `system`, `tools`, `mcp_servers` or `skills`, and they apply to that session only. In TypeScript:

```ts
const session = await client.beta.sessions.create({
  agent: {
    type: "agent_with_overrides",
    id: agent.id,
    system: "Write today's lift and snow report for parents of young racers.",
  },
  environment_id: environmentId,
});
```

The `id` names the pre-created agent, and `version` is optional in this form. Other sessions continue to use the agent's own definition.